**Running computer use on Sonnet 4.6 with Opus 4.7 as consultant**

To have Claude Sonnet 4.6 operate a 1280 by 720 display while consulting Claude Opus 4.7 for guidance, Anthropic's example from May 13, 2026 calls `client.beta.messages.create` with `model="claude-sonnet-4-6"` and passes two beta flags and two tools:

```python
betas=["advisor-tool-2026-03-01", "computer-use-2025-11-24"],
tools=[
    {
        "type": "advisor_20260301",
        "name": "advisor",
        "model": "claude-opus-4-7",
    },
    {
        "type": "computer_20251124",
        "name": "computer",
        "display_width_px": 1280,
        "display_height_px": 720,
    },
],
```

The second entry declares the computer tool and its display size. The first names the consulted model and switches on the advisor tool (beta).